For a solar-installation quoting tool, a developer has prepared a vault entry for the long-lived secret she expects to receive once installers start paying for their own Claude usage. She wants to know what value to put there.

Linked billing, in beta on the Claude API, identifies the back end another way. The back end proves who it is with short-lived tokens issued by the developer's own identity provider, through Workload Identity Federation. What she needs ready is an identity provider that issues tokens to her servers.

AWS, Google Cloud, and Kubernetes are examples of such issuers. If her provider isn't among the listed identity providers, she can still use it, because any OpenID Connect provider can be registered as a federation issuer.